**Q: My MCP server has a catch-all tool, but its description spells out very clearly which operations only read and which ones change data. I assumed good documentation would get it through Anthropic's connector directory review. Won't it?**

It won't. Documenting safe versus unsafe operations inside one tool's description doesn't satisfy the requirement. Anthropic's directory review needs the operations to be in separate tools.

Split the catch-all into a read-only tool and one or more write tools. The read-only tool takes the safe HTTP methods, such as GET, and the write tools take the unsafe ones, such as POST, PUT, PATCH, and DELETE. Ideally, go a step further and divide the write side by action type, with separate tools for create, update, and delete.